Before approving a trial, an infrastructure lead asks his team a simple question: when this agent runs a command, which computer does it run on, and what stops it from touching things it shouldn't?

In the OpenShell quickstart for Claude Managed Agents (in the anthropics/claude-quickstarts repository), the work is split across two places. The agent loop runs on Anthropic's servers. The agent's tool calls, such as its bash commands and file operations, run in an NVIDIA OpenShell sandbox on the team's own machine, and each session gets its own sandbox.

OpenShell confines each sandbox to what `policy.yaml` allows. The policy is enforced outside the sandbox, so the rules are applied from beyond the agent's process. The lead should also know the policy's limit: `web_fetch`, `web_search` and MCP servers run on Anthropic's side and never pass through the sandbox.